**My server advertises `capabilities.tasks`, which should be all the MCP Inspector needs. Yet after switching Protocol Era to modern, the Tasks tab vanished. Why?**

`capabilities.tasks` unlocks the **Tasks** tab only on a legacy connection. On a modern connection (MCP revision 2026-07-28), tasks are an extension, identified as `io.modelcontextprotocol/tasks` and defined in SEP-2663, and the Inspector shows the tab only when the server advertises that extension. On modern connections, `server/discover` supplies the server's `capabilities`, including `extensions`.

Expect more differences than tab gating. Tasks change more between the two protocol eras than any other feature: the modern era drops the **Run as task** control, `tasks/list` and the blocking `tasks/result` call.